**When a new instruction mode takes effect, and what a typo does**

After a person switches instruction modes in Claude Code, the module reloads and the changed set of files arrives with whichever context is built next: a compaction, `/clear`, a fresh conversation, or simply the following turn. A mistyped mode outside the four accepted values earns a single notice in the transcript and is treated as the default. Both behaviours concern the `instructionFiles` option of the built-in agents-md plugin.